**What do `origin` and `verified_origin` tell my Inference hooks server?**

*I figured no origin means nothing external is involved, and `false` means the server is spoofed.*

Neither reading is right. In Inference hooks (Claude Enterprise only), a tool call's `tool_info` object describes who provides the tool. Some third-party tools include `origin`: the scheme and host of the server's URL, plus the port if it's non-default. It may be a private or local address, even `localhost`. If `origin` is missing, the address is unknown, which is not a sign of safety.

Wherever `origin` appears, `verified_origin` comes with it. It is `true` only if Anthropic itself makes the connection to that server. A `false` value tells you just that Anthropic hasn't confirmed the origin, nothing more.